**Welcome note for an engineer joining the Compliance API integration**

Hello, and welcome. Your first ticket involves local sessions, so here is the background. The session endpoints are available only to Claude Enterprise organizations.

A local session is a conversation with Claude that runs on a user's machine while that user is signed in with a Claude Enterprise account. Six products produce them: Cowork in Claude Desktop; Claude Code in a terminal, Claude Desktop, or an IDE extension; the Claude Science desktop app; Claude for Microsoft 365 (Excel, PowerPoint, Word, Outlook); the Claude add-ins for Google Docs, Google Sheets, and Google Slides; and the Claude in Chrome extension's classic side panel and scheduled shortcuts. Coverage is stable for Cowork, Claude Code, and Microsoft 365, and in beta for the others.

You will call three routes:

- `GET /v1/compliance/apps/sessions/local` for the metadata list
- `GET /v1/compliance/apps/sessions/local/{session_id}` for one session's metadata
- `GET /v1/compliance/apps/sessions/local/{session_id}/messages` for its transcript

Each needs the `read:compliance_user_data` scope. They draw only on the shared Compliance API rate limit; the second request budget on the remote session endpoints does not apply to them.

Try this first:

```bash
curl --fail-with-body -sS -G \
  "https://api.anthropic.com/v1/compliance/apps/sessions/local" \
  -H "x-api-key: $ANTHROPIC_COMPLIANCE_ACCESS_KEY" \
  -H "anthropic-version: 2026-10-21" \
  --data-urlencode "created_at.gte=2026-07-01T00:00:00Z" \
  --data-urlencode "limit=100"
```

You will get metadata without transcript content, spanning every linked organization our key can read. Don't look for a user or organization filter, because only the remote session list has those. Here you narrow by time, using `created_at.gte`, `created_at.gt`, `created_at.lt`, and `created_at.lte`. Every value is an RFC 3339 timestamp and must include a UTC offset.